Routing Claude API calls from the Anthropic CLI (`ant`) through a different host, such as a proxy or gateway, takes one setting. It can be given as the `--base-url` flag or exported in the environment. The exported form comes with a catch in version 2.17.0 and later, since requests made with `--profile <name>` disregard it. That environment variable is `ANTHROPIC_BASE_URL`.